Assuming that the latest Claude release will lower the bill is unsafe without a test on the real workload. Two measurements show different ways in which the assumption fails. In coding, the newer model at default effort was the more expensive one per solved task. In one research benchmark, the newer model was cheaper per task, yet its score fell. The newer model in both cases was Claude Fable 5.2, and the model it was measured against was Claude Fable 5.1.